**Where's the button to put my plugin in our Claude organization's library?**

*Looked in the share dialog. No option for everyone.*

The share dialog has no whole-organization option, because that job belongs to publishing. Go to your plugins list at claude.ai/customize/plugins/yours, open the plugin you made, and select **Publish to org** at the top of its page. That sends it toward your organization's library, where an Owner decides who can find and install it. You need a Team or Enterprise plan. What follows depends on the **Publishing** setting an Owner chose: the plugin may wait for review or publish without one, and under **Off** the button doesn't appear.